The founder of a note-taking startup runs a Windows bot that joins calls hosted by her customers, whose Zoom accounts are separate from her company's. She wants to know whether the bot needs anything extra to get into those calls.

According to the zoom-meeting-sdk-windows skill in the partner-built Zoom plugin (anthropics/knowledge-work-plugins), it does. Beginning March 2, 2026, Zoom Meeting SDK apps that join meetings outside their own account must be authorized. The skill lists three tokens, and the app uses one of them, set as a field in JoinParam:

- App Privilege Token (OBF), in `app_privilege_token`, which the skill recommends for bots
- ZAK token (Zoom Access Key), in `userZAK`
- On Behalf Token, in `onBehalfToken`, for specific use cases

The requirement as the skill states it concerns meetings outside the app's account.